Claude Platform on AWS has a limitation around user profile enforcement: the enforcement fields don't always report actions there. Those fields are `enforcement_status`, which summarizes open actions in one value, and `enforcement_actions`, which lists them. An action is a restriction or ban that Anthropic places on a user profile, the record you create for each end customer.